Token counting, which estimates a message's input tokens before sending, is supported on the Claude API by all active models. In the Opus family its supported models are `claude-opus-5-6`, `claude-opus-5-5`, `claude-opus-5`, `claude-opus-4-8`, `claude-opus-4-7`, `claude-opus-4-6` and `claude-opus-4-5-20251101`. In the Sonnet family they are `claude-sonnet-5-6`, `claude-sonnet-5-5`, `claude-sonnet-5` and `claude-sonnet-4-6`. The feature is called through `messages/count_tokens`.